**`/etc/claude-code/.claude/skills/` on Linux**

An administrator who wants a Claude Code skill available throughout an organization puts it on every machine, in a location such as `/etc/claude-code/.claude/skills/` on Linux. That path is the `.claude/skills/` folder nested inside the machine's managed settings directory. Placing skills there is how organization-wide deployment through Claude Code's enterprise managed settings works.